Dev has paid for Claude's Max 20x plan for his solo app business. One day he sees an unfamiliar plan name attached to his subscription and worries that he was switched to something more expensive, or that he has to cancel and sign up again to keep his access.

Neither is the case. The Claude Max 20x plan is now called the Ultra plan. People who already subscribe to Max 20x move to Ultra automatically, and their price does not change. Dev doesn't need to re-subscribe or request the move.

Under its new name, the plan includes 10 times the Pro plan's usage every week. It also has no five-hour limit for verified accounts, meaning accounts that Anthropic has automatically verified using factors like account and payment history. A temporary limit applies to an account that isn't verified yet.